**`OTEL_ATTRIBUTE_VALUE_LENGTH_LIMIT` and truncation in Claude Code**

`OTEL_ATTRIBUTE_VALUE_LENGTH_LIMIT` is an OpenTelemetry SDK limit on attribute values, with logrecord and span variants. Claude Code compares it with its own content limit, `CLAUDE_CODE_OTEL_CONTENT_MAX_LENGTH` (default 61440 UTF-16 code units). When one of these SDK limits is set lower, Claude Code truncates content-bearing attributes at that smaller value. This keeps the `[TRUNCATED ...]` marker inside the SDK limit.